**Why seats can be taken by people who have not joined (Claude Enterprise)**

Seats can be occupied before anyone accepts an invitation, if the Claude Enterprise plan has a finite seat pool. There are two ways to get such a seat back: withdraw the invitation, or wait until it expires. Organizations whose plan has no seat pool have nothing to recover, because their invitations use up nothing. When looking through invites with the Admin API, the unaccepted ones that hold seats are those marked `pending`.